An HTTP 403 from `POST /v1/organizations/workspaces/{workspace_id}/rate_limits/{rate_limit_id}` on the Claude API may carry a specific error code. A client finds it by reading `error.details.error_code` in the body of the response. Beyond the general HTTP errors common to all methods, the code listed for this beta Set Workspace Rate Limits call is `sandbox_egress_restricted`.